Brand guidelines at a florist-delivery network say that the company name goes on everything, so a developer typed `Petal Ops <ops@example.com>` as an email address in the settings of the self-hosted Claude Managed Agents server. The server log objected with a message containing:

```text
must be one plain email address
```

An address in these settings takes the form `local@domain` and nothing else. A display name, the readable label placed in front of an address, isn't accepted. For the florist, the correct value is `ops@example.com`, with the `Petal Ops` label and the angle brackets taken out. The developer edits the value and restarts the server, as after any settings fix. This is a mail error, so it turns up in the output of the `check-mail` command too.